**Keeping both old and new Claude chats out of future training**

To stop Anthropic from using past conversations as well as upcoming ones in future model training, a Claude Free, Pro or Max user switches off Model Improvement in Privacy Settings. Coding sessions are covered along with chats. Opting out does not reach backward into work that has begun, so training runs underway at that moment and models whose training is finished continue to include the data.